**My handler sees `rate_limit_error` from the Claude Messages API. How can it tell whether I grew too fast or exceeded my per-minute limit?**

The error type won't tell you. A 429 caused by a ramp limit, the cap on how fast your organization's token usage on a model can grow, uses `rate_limit_error`, exactly like an ordinary rate limit. On the Messages API, the distinguishing field is `error.details.error_code`, which is set to `ramp_limit_exceeded` for ramp limits.

In Python, given the parsed JSON body of the 429 response as a dictionary:

```python
def is_ramp_limit(body):
    details = body.get("error", {}).get("details") or {}
    return details.get("error_code") == "ramp_limit_exceeded"
```

Branch on that check when you want the two cases handled differently.